**Refusing Claude account links by email domain in Slack**

An Enterprise-plan organization under a parent enterprise organization can refuse sign-in from Slack users whose profile email falls outside the enterprise's verified domains. That list of domains is common to every organization in the enterprise. The effect reaches further than one organization: once any of them enables the check, Slack users on a verified domain can no longer link a Claude account to an organization outside the enterprise. An Owner enables it for Claude Tag on the **Slack** page, under **Advanced** > **Access**, with the toggle **Restrict to your verified domains**.